**Contents of `gen_ai.input.messages` and `gen_ai.output.messages` for a session turn**

`gen_ai.input.messages` on a Claude Managed Agents turn span (`anthropic.session.turn`) holds your messages and tool results, `system.message` events, and messages from other threads. `gen_ai.output.messages` holds the agent's messages, tool uses and tool results. Both OpenTelemetry attributes require the Full content mode, which puts prompts and responses in spans. The default mode, Metadata only, leaves them out. Destinations export only metadata for organizations that have a HIPAA or FERPA data-handling restriction with Anthropic, whatever their content mode.